**How do I skip onboarding for new users?**

*Claude Desktop on 3P. I want new staff to land on the home screen with no question about their work and no walkthrough.*

Set `disableFeatureDiscovery` to `true`. In Claude Desktop on third-party platforms (3P), version 20.10192.0 or later, that key skips both the first-start question about what kind of work the user does and the guided setup, the first task in which Claude shows the plugins and connectors that your organization set up. The key has one more effect: it hides the app's announcements of new features.

The guided setup remains available on request. A user can start it by entering this command in the message box:

```
/setup-claude
```